**I write Python, not TypeScript. Am I right that MCP Server Dev's build-mcp-server skill can still set me up?**

You are right. When the `build-mcp-server` skill in the MCP Server Dev plugin for Claude reaches the framework phase of its workflow, it picks one of two options: FastMCP for Python, or the TypeScript SDK. Python is therefore covered through FastMCP. The framework choice is the fourth of the skill's five phases for building an MCP (Model Context Protocol) server. It follows the deployment-model recommendation and the tool-design pattern, and it comes just before the skill scaffolds your project.